If a long Messages API chat never gets summarized, check whether the request asked for it, because the behavior is opt-in. The Python SDK passes the beta header through `betas`, and the edit goes under `context_management`:

```python
response = client.beta.messages.create(
    betas=["compact-2026-01-12"],
    model="claude-opus-5-6",
    max_tokens=16000,
    messages=messages,
    context_management={"edits": [{"type": "compact_20260112"}]},
)
```

The header uses hyphens (`compact-2026-01-12`) while the edit type uses an underscore (`compact_20260112`). Together they enable Claude's threshold compaction beta.